**Q: When the cookbook's hybrid search blends embedding results and keyword results, is it an even 50/50 split?**

No, the default is 80% weight for semantic search and 20% for BM25 keyword search. The Python `retrieve_advanced` function in the Claude Cookbook contextual retrieval guide (September 13, 2024) works in three steps. First, it gets the top 150 results from both semantic search and BM25. Next, it merges the two rankings with weighted Reciprocal Rank Fusion. Finally, it returns the top-k highest-scoring results after fusion, where k is the number of results you want. The weights are tunable, so experiment to balance semantic understanding against keyword precision for your use case and data.